Yesterday a developer created an agent through the Claude API for a podcast show-notes tool. Today she lists her agents with `ant`, Anthropic's CLI, and it's missing. Her first guess is that a teammate deleted it, and she is about to build it again.

When an agent, session or file seems to disappear, the usual cause is a token scoped to a different workspace than the one that created the resource. An interactive-login token covers one organization and at most one workspace, and the API shows only what belongs to that workspace. She can see the active workspace with:

```sh
ant auth status
```

If it differs from the workspace where the agent was made, she should use a profile (a saved login) bound to the right one. `ant profile list` shows the profiles she has, and `ant profile activate <name>` switches the default.